**What is 169.254.10.10, and why does it block my AKS sandboxes?**

*First time on Azure Kubernetes Service. My self-hosted Claude Managed Agents sandboxes, in `gateway` mode, refuse to start and mention `169.254.10.10`. I never configured that IP.*

That address is LocalDNS on AKS, a DNS server on the node, which also uses `169.254.10.11`. When `egress.mode` in `cma-values.yaml` is `closed` or `gateway`, a sandbox tests both on TCP port 53 and refuses to start if it connects. It tests NodeLocal DNSCache at `169.254.20.10` on the same port.

The fix in either case is to turn off the node's DNS server, so turn off LocalDNS. On a cluster running NodeLocal DNSCache, be aware that the cache can also answer at the cluster DNS address. After turning it off, update any `gke.dns` value in `cma-values.yaml` to match.